Sending first and listening second feels natural, but it loses events in Claude Managed Agents (beta). This TypeScript, in which `sendMessage` posts a message to the session and `openStream` opens its SSE connection, is incorrect:

```ts
await sendMessage(sessionId, text);
const stream = await openStream(sessionId);
```

Events produced before the second line has opened the connection are never delivered on `stream`. The fix is to move the `openStream` line to the top so that the connection exists before any event goes out, an arrangement called stream-first ordering.